In a streamed Claude API response, the tool search tool first appears as a `server_tool_use` content block with an ID that starts with `srvtoolu_`. A `content_block_start` event opens the block, and a `content_block_delta` event then carries the search pattern as an `input_json_delta` with `partial_json`:

```sse
event: content_block_start
data: {"type": "content_block_start", "index": 1, "content_block": {"type": "server_tool_use", "id": "srvtoolu_xyz789", "name": "tool_search_tool_regex"}}

event: content_block_delta
data: {"type": "content_block_delta", "index": 1, "delta": {"type": "input_json_delta", "partial_json": "{\"pattern\":\"weather\"}"}}
```

After the pattern, the stream pauses while the search runs.